**One switch, 83% off a triage session**

Triaging 20 issues on Claude Sonnet 5 averaged $0.57 USD per session under one configuration and $3.36 USD under another, in six runs that Anthropic made on August 19, 2026, three for each. Both sets capped `max_tokens` at 700 and left thinking at the model's default. The setting behind the 83% saving was prompt caching, turned on in the cheaper runs and off in the costlier ones.